**Q: In my manual loop, once a browser action errors I just `break` and ignore the remaining browser calls. That's enough, right?**

Skipping the actions is correct, but ignoring the calls is not. In a manual loop for the Anthropic TypeScript SDK's beta browser toolset (`browser_toolset_20260801`), you must not run a turn's later browser actions after an `is_error` result, yet every skipped `tool_use` still needs a result of its own. Keep iterating, and for each skipped block `use`, add an error result to your `results` list in place of calling `browser.toolResult(use)`:

```ts
const { id: tool_use_id, toolset_name } = use;
results.push({
  type: 'tool_result',
  tool_use_id,
  toolset_name,
  is_error: true,
  content: 'Not executed: an earlier action in this turn failed.',
});
```

Both `tool_use_id` and `toolset_name` come from the skipped block.